Grace asked her report-writing agent to condense its history, yet the run ended without a summary and her logs show a warning. The final message had `stop_reason: 'max_tokens'`.

In the Anthropic TypeScript SDK's tool runner, `compactBeforeNextTurn()` (beta `compact-2026-09-04`) only schedules a compaction, and some endings skip it. When the run ends on a turn that was cut short, as Grace's was, the pending compaction is skipped with a warning if that turn has tool calls that never ran or if it can still be resumed. With the resumption beta (`resumption-2026-10-08`), the same happens when the turn's last complete block is thinking, or a server tool's call or result.

Two other endings also skip the pending compaction: `max_iterations` ending the run after a turn with tool calls, and a `break` out of the `for await` loop.